**`--count-tokens --mode error`: the no-cost opening run**

`--count-tokens --mode error` makes the Python script `drop_block_probe.py` replay captured conversations against the Claude API's `/v1/messages/count_tokens` endpoint with `prefix_mismatch_behavior` `"error"`. The endpoint is free and samples nothing, yet it checks thinking blocks on preserved-thinking models such as Claude Sonnet 5.5. Each 400 marks a break, meaning a block whose preceding conversation was edited.

```text
python3 shared/preserved-thinking-migration/drop_block_probe.py captures/ --yes --count-tokens --mode error
```

The endpoint returns no `input_transformations`, the response array that lists dropped blocks, so this run reveals whether and where something broke but cannot total the dropped blocks.